To try out an agent scenario in Anthropic's agent-sdk-workshop repository, whether as an author testing new work or as an attendee following a README, a person passes the scenario's name to the `workshop` script. These scenarios are called breakouts. One stored at `02-breakouts/my-agent` goes by the name `my-agent`, so it launches with:

```bash
./workshop breakout my-agent
```

The general form of the command is `./workshop breakout <name>`.